**Q: No ledger, no storefront connected. How does the Small Business plugin find out where the business is based?**

It asks. If neither a ledger nor a storefront is connected, or the connected record is missing a field, the smb-onboard skill in Anthropic's Small Business plugin tells Claude to put one question to the owner during the onboarding interview: "Which country is the business in, and what currency do you invoice in?" The financial year end, the third locale field in the owner profile, is handled with a condition. It defaults to the country's common convention only after the owner confirms it, so Claude is not meant to assume the date from the country alone.